When a consultant needs a proposal, contract or quote, the work can be split in two: Claude prepares a draft from the consultant's own templates, adding pricing and taxes, and the consultant handles review and sending. That final step takes place inside Bonsai. This arrangement is the Proposals and contracts feature of the Bonsai plugin, which is listed in the Claude marketplace for freelancers and consultants.